Halfway through assembling a tide-and-weather briefing for a sailing school, an agent stops making progress, and the developer's own server logs show nothing unusual. The agent runs on Claude Managed Agents (beta, header `managed-agents-2026-04-01`), so the next place to look is the session's own record of events. A session reports its errors as `session.error` events.

No code is needed to read them. A Developer or Admin opens the Sessions page in the Claude Console (`platform.claude.com/sessions`), selects the session, and opens the **Events** tab of the Inspector side panel. That tab lists every raw event on the current thread in the order the server sent it, and selecting a `session.error` event shows its JSON. To point a colleague at the same spot, the developer appends `?event={event_id}` to the session URL.